**`{"type": "self"}` and which agents can be listed**

The entry `{"type": "self"}` lets a Claude Managed Agents agent (beta) list itself in `subagents.predefined_agents` or `workflows.predefined_agents`. When read back, the entry appears as the agent's own `id` and `version`. Listing other agents has a restriction: one that has `multiagent` set can't be another agent's subagent, nor appear in another agent's workflows list. The `multiagent_20261001` type shown here isn't available on Amazon Bedrock.

```json
{
  "multiagent": {
    "type": "multiagent_20261001",
    "subagents": {
      "type": "enabled",
      "predefined_agents": [{ "type": "self" }]
    }
  }
}
```